A legal operations manager at a retailer is asked which AI rules might touch the business and does not know how to break the question down. The cold-start interview in the ai-governance-legal plugin (Anthropic's claude-for-legal repository), the setup conversation that builds a team's practice profile, splits the regulatory footprint into five prompts.

The first is jurisdictional footprint: where customers, employees, data subjects and business operations are, and whether AI touches people in any of those places. The second is cross-border AI regimes: if the company has users, customers or employees outside its home jurisdiction, Claude researches whether those jurisdictions' AI regimes reach the company's activity. The remaining three are US state AI laws, sector regulation, and contractual requirements. Taken together, the prompts cover geography, industry and customer contracts.